**New to Claude here. I keep copying its answers and pasting them into Apple Notes by hand. How do I get it to save there on its own?**

Connect the "Read and Write Apple Notes" extension. It is a desktop extension, which means it runs in the Claude desktop app on a Mac, so the setup has two parts:

1. Install the Claude desktop app on your Mac.
2. In the app, open Settings > Connectors > Browse connectors > Desktop extensions and connect "Read and Write Apple Notes".

Once it is connected, Claude can save content straight into the Apple Notes app on that Mac. You no longer need to download a file or copy anything manually.